To make sense of a numeric error code that arrives from native code in a Zoom React Native integration, a developer has to consult the documentation for the platform involved, iOS or Android. The partner-built Zoom plugin in anthropics/knowledge-work-plugins puts it this way in its architecture notes: "Numeric error codes from native must be interpreted by platform docs." The rule concerns the Zoom Meeting SDK for React Native, `@zoom/meetingsdk-react-native`, a wrapper over MobileRTC and ZoomSDK.